A product designer at a travel agency is sketching a hotel picker that appears inside a Claude conversation. Her mock-up has a "Done" button that dismisses the picker, and she expects that a second search will refresh the same picker with new hotels.

Neither assumption matches how MCP app widgets behave, as described in the `apps-sdk-messages.md` reference of the `build-mcp-app` skill (mcp-server-dev plugin, anthropics/claude-plugins-official). An MCP app widget is HTML that the host mounts in an iframe when Claude calls a tool with `_meta.ui.resourceUri` declared. That iframe persists in the transcript, and there is no explicit "submit and close". Each instance is long-lived. Instances are also not reused across calls: the next call to the same tool mounts another iframe alongside the first. After two searches, her conversation holds two pickers, and the design has to account for the earlier one still being there.